A developer at a news organization uses the company's issue-tracker connector in Claude Desktop on 3P and wants the same tools while coding. He is about to copy the server's address and look for a token so that he can wire it up himself.

That work isn't needed if the administrator defined the server in `managedMcpServers`, the key that lists the organization's managed MCP (Model Context Protocol) servers. The key makes the same managed servers available in Code sessions. The app handles the connection and the authentication, and the Code session sees only the resulting list of tools.

So the developer starts a Code session and uses the issue-tracker tools that appear there. `managedMcpServers` is an always-applied key, which means it takes effect on every Code session and user-level Claude Code settings cannot override it.